**`.act.email` in the session token**

`.act.email` is the claim holding the session creator's email in the JWT of a Claude Code self-hosted session. A wrapper script, which the runner starts in place of the Claude Code binary, reads it when its credential exchange needs the email. The claim is not always there. The token includes it only if the surface that created the session recorded it, and a CLI-dispatched session can lack it, so the wrapper must handle the absent case. Self-hosted environments are in public beta on Team and Enterprise plans.